A Thomson Reuters Account, a completed switch to the next generation of CoCounsel, and a license for CoCounsel Legal: these are what a person must have in place before using one Thomson Reuters connector in Claude. Holding only one or two of them falls short of what the Claude marketplace listing asks for. The connector with these three requirements is the CoCounsel Legal connector.